**`tool_result` blocks in the Claude Cookbook agent loop**

`tool_result` blocks carry tool output back to Claude in the Claude Cookbook's context engineering agent loop (Python). The loop first appends the assistant message, then a single `user` message whose content lists one `tool_result` per tool call, matched by `tool_use_id`. It finishes when a response has no `tool_use` blocks, which marks the final answer, or when `max_turns` is reached.

```python
messages.append({"role": "assistant", "content": serialized})
if not tool_calls:
    break

tool_results = []
for call in tool_calls:
    result = execute_research_tool(call["name"], call["input"], notes)
    tool_results.append(
        {"type": "tool_result", "tool_use_id": call["id"], "content": result}
    )
messages.append({"role": "user", "content": tool_results})
```